**VPC Service Controls and Claude Tag**

VPC Service Controls on a Google Cloud project change how Claude Tag must be admitted. An IP-based access level, meaning one that admits callers by IP address, does not let Claude's requests through when they use a BigQuery connection or a Google Cloud identity. The admin instead adds ingress rules for the BigQuery connection or for the Google Cloud identity, whichever Claude Tag uses.